Fourteen and 30 days are the two windows over which a plant sees its OEE, the three OEE components, output versus plan and downtime minutes, with week-over-week movers alongside. Every point comes from stored day records, and a missing day is left as a gap, not plotted as zero. To open with history, the first run back-fills whatever days the exports fully cover; if there is nothing to back-fill, week-over-week is omitted and a no-history message is shown. The Claude for Manufacturing skill `morning-plant-pulse` calls this the Trend panel of its Operations Command Center dashboard.